With the console of a self-hosted Claude Managed Agents server, a webpage that the server itself serves, a person can create agents and run sessions in a browser. It also manages environments, credential vaults, memory stores, and skills. None of this calls for an SDK or a CLI. The same work can be done from your code or from the `ant` CLI by calling the self-hosted server's API.